**Q: Our scripted Claude Code run uses `--bare`, and I pass a hook in through `--settings`, but the hook never fires. What am I missing?**

Hooks passed with `--settings` don't run under `--bare`, so a run that needs them shouldn't use `--bare`. Drop that flag for this job.

The confusion is understandable. `--bare` skips your hooks, skills, MCP servers, and `CLAUDE.md` files from the repo and your home directory, and three flags explicitly pass in what a `claude -p` run does need: `--append-system-prompt`, `--mcp-config`, and `--settings`. Hooks are the exception to that pattern, because supplying them through `--settings` doesn't make them run in bare mode.